With about 100 skills behind Vercel's data science agent d0, collisions between skills had not yet forced the company to remove one, according to Chief of Software Andrew Qu, who nonetheless expects that point to come eventually. On the question of how the agent chooses among so many skills, Qu said Vercel had found one model very good at matching a request's intent to a skill: Opus, and specifically Opus 4.8.